**How long Anthropic keeps voluntarily shared Claude Code sessions**

Up to two years is the period for which Anthropic securely stores the Claude Code data that an organization has chosen to share with it. When Anthropic uses that data to train models, it does not associate the data with other customer information. Both commitments belong to the Development Partner Program, the voluntary arrangement through which eligible organizations contribute Claude Code sessions to improving Claude.